**A short offer at the close of a task**

Once a task is finished, a plugin in Anthropic's claude-for-legal repository can add a brief note pointing to a community skill that may help with that kind of work. The note credits the legal-builder-hub with finding the skill, supplies the skill's name and a one-line description, and ends with the question "Want to take a look?". Including it is optional for the other plugins. This light check is described in related-skills-surfacer, the legal-builder-hub plugin's skill for suggesting community skills.